The agent behind an invoicing tool's code reviews seems unaware of the team's written review rules. An engineer recently tidied the GitHub repository and moved those rules into a `tools` subfolder.

That move is the likely cause. Claude Managed Agents (beta) discovers repository skills, which are instruction folders in a repository mounted on a cloud sandbox session, only at `.claude/skills/<skill-name>/SKILL.md` in the repository root. These locations aren't discovered at session start:

- `.claude/skills/SKILL.md`, because no skill directory surrounds the file.
- `.claude/skills/tools/code-review/SKILL.md`, because it is nested more than one directory level deep.
- `skills/code-review/SKILL.md`, because that `skills` directory is outside `.claude`.

The engineer's layout matches the second case. Moving the file to `.claude/skills/code-review/SKILL.md` fixes the path, and a new session picks it up, since the scan happens once when a session starts.